Hash first, original value later: a Claude sign-in splits one random string across two requests. The redirect to the authorization endpoint includes only the string's `S256` hash, as `code_challenge`, next to `code_challenge_method=S256`. The unhashed string, called the code verifier, never appears in that URL and goes to `auth.claude.com` in Step 3, when your back end exchanges the code. This mechanism is Proof Key for Code Exchange (PKCE), and in the Sign in with Claude beta on Claude Platform it is mandatory.